# Code review: a tool error message ported to the Claude API

A pull request moves an agent from another API to the Claude API. When a client tool, meaning a tool that the application executes, hits a rate limit, the ported code builds this message:

```json
{ "role": "tool", "content": "failed" }
```

**Comment 1: the role.** The `tool` role is carried over from an API that gives tool traffic special roles such as `tool` or `function`. The Claude API integrates tools into `user` and `assistant` messages instead. Content is an array of `text`, `image`, `tool_use`, and `tool_result` blocks. Claude's generated content and `tool_use` blocks go in `assistant` messages, while client content and `tool_result` blocks go in `user` messages. This outcome belongs in a `user` message.

**Comment 2: the flag.** Nothing marks the outcome as an error. A failed client tool, or an invalid call, is answered with a `tool_result` block in which `is_error` is `true`.

**Comment 3: the wording.** The word `"failed"` names no cause and suggests no next step. Including both gives Claude enough context to adapt without guesswork.

The revised message addresses all three comments, and `tool_use_id` ties it to the original call:

```json
{
  "role": "user",
  "content": [
    {
      "type": "tool_result",
      "tool_use_id": "toolu_01A09q90qw90lq917835lq9",
      "content": "Rate limit exceeded. Retry after 60 seconds.",
      "is_error": true
    }
  ]
}
```